# Worked Example: A Kitchen Renovation in a Claude Project

Dana is updating her kitchen and wants plans, budget figures and decisions in one place. Managing a home renovation is a typical use of a project in the Claude apps, as are developing a new product, creating content, designing a course and planning personal finances.

**Creation.** Dana starts a new project, names it "Kitchen Renovation," describes it as planning the design and budget for her kitchen update, and confirms. A project can be private for personal use or public for team collaboration. She picks private.

**Knowledge base.** She uploads a contractor's quote as a PDF, her budget as a CSV and her measurements as a text file. The knowledge base also accepts documents and can connect to Google Drive. Everything she adds becomes context for all chats in this project.

**First chat.** Dana asks Claude for design ideas. Midway through, she uploads a showroom brochure as an example of a look she likes. Because she uploaded it during the conversation, it stays out of the project knowledge, which suits a file she needs only once.

**Second chat.** To work on budget calculations, she opens a new chat and mentions "the countertop we chose." That choice was made in the design chat and never recorded anywhere else. Separate chats in a project don't share context unless the information is placed in the project knowledge base, so she cannot rely on it carrying over.

**The fix.** Dana writes her decisions into a text file and adds it to the knowledge base. Her chats in the project now have the quote, the budget, the measurements and the decisions as context.